# Intake Form: What to Collect Before Adding a Claude Tag Credential

Ask the owner of a service these questions before building the `auth` object for a Bundle credential in the Claude Tag API (beta, for Claude Enterprise organizations). That required object holds the secret and settings for one credential type.

**1. How does the service authenticate?** The answer becomes `auth.type`. The API can add, update and delete `bearer`, `basic`, `gcp_service_account_key` and `oauth2_jwt_bearer` credentials. Every other answer on this form sits beside `type` in the same object.

**2. For HTTP Basic authentication: what are the username and password?** Both `username` and `password` are required. Some services expect their API key as the username, and an empty string is a valid password:

```json
{"type": "basic", "username": "YOUR_API_KEY", "password": ""}
```

**3. For a Google Cloud service account: where is the JSON key file?** The required, secret field `key` takes the text of that file as a string, not its path.

**4. For Google: which OAuth scopes are needed?** The required `scope` field holds one scope, such as `https://www.googleapis.com/auth/devstorage.read_only`, or several in one string with spaces between them.

**5. For Google: whose identity should Claude use?** If the service account's own identity is right, leave out `subject`. If Claude should act as a Google Workspace user, record that user's email address for `subject`.

**6. If a user was named: is domain-wide delegation in place?** The service account needs it before `subject` can be used, and a Google Workspace administrator is the person who grants it.